**Worked example: matching a sales follow-up to Day AI Connector tools**

Suppose a salesperson uses Day AI, a customer relationship management (CRM) product, and has added the Day AI Connector to Claude. The Connector gives Claude direct access to that person's richly-structured customer data in Day AI. According to the product's Claude marketplace listing, this enables intelligent automation and decision-making grounded in real customer context.

The salesperson wants to review a prospect, update the deal and follow up by email. The listing names its tools without describing them, so the matching below goes by tool name.

1. **Finding context.** The search and lookup tools are `keyword_search`, `search_related_objects`, `read_object_history` and `web_search`. The first three names fit locating the prospect, finding what is linked to it and seeing its history, while the last refers to the web.
2. **Changing records.** For the deal itself, the matching name is `create_or_update_opportunity`. A new contact or company corresponds to `create_or_update_person_organization`, and pipeline stages have `create_or_update_pipeline_stage`. The same group also contains `analyze_before_create_or_update`.
3. **Following up.** Email is covered by two distinct tools, `create_email_draft` for a draft and `send_email` for sending. A third messaging tool, `send_notification`, is named for notifications rather than email.

All three parts of the request have counterparts among the tools of this one Connector.